The in-memory transport of the `mcp` package became the way the Claude Agent SDK for Python serves in-process MCP servers in version 0.2.140. It replaced hand-rolled JSON-RPC dispatch in the SDK. With the change, hand-built `mcp.server.Server` instances began working at full fidelity: their resources, their prompts and all result content types reach the CLI verbatim.